What should a Java service keep after uploading a product manual to the Claude Files API? It should keep the file's ID, since that string names the file in a message's document block, and since `client.files().delete`, `.download` and `.retrieveMetadata` all expect a file ID. In the Claude Java SDK (2.56.0 or later, with no beta header), the upload returns a `FileMetadata`, and its `id()` method supplies the string.

```java
String fileId = meta.id(); // meta is the FileMetadata from client.files().upload(...)

DocumentBlockParam manual = DocumentBlockParam.builder()
    .fileSource(fileId)
    .build();

client.files().retrieveMetadata(fileId);
```